Privilege scoping, in Anthropic's guide "Zero Trust for AI agents", determines when an agent's permissions apply and how long they last. It is distinct from a permission model, which defines what agents can do. The guide contrasts two approaches: static permissions granted at deployment remain active indefinitely and create persistent exposure, whereas dynamic privilege scoping grants access only when needed and revokes it automatically, limiting blast radius and exposure windows.